Ben teaches an evening coding class, and most of his students use Claude without paying. He plans an exercise in which each student hooks a self-built server up to Claude, then a second exercise with a different server. Before printing handouts, he wants to know whether anyone must upgrade.

The feature involved is the custom connector, which is how a Model Context Protocol (MCP) server's URL gets added to Claude, including when testing an MCP App (an interactive UI served by such a server). Custom connectors are available on all Claude plans, so every student can do the first exercise. The limit to plan around is that the Free plan allows only one custom connector, so students on Free cannot keep both servers added as custom connectors together. Students add one by clicking their profile, then **Settings**, **Connectors** and **Add custom connector**.